Mei Lin keeps the usage dashboards for a company that runs Claude Code on more than one provider, and she wants one chart line per model, with spending beside it. Her teammate writes hooks, the scripts that Claude Code runs at points such as tool use, and he wants them to know which model is active.

Claude Code 2.1.345 covers both. Its OpenTelemetry data gained `canonical_model`, which names a model the same way on every provider, so Mei Lin can group by that one name. The release also added each request's cost and context window size to OpenTelemetry, along with an event for plugins that don't load.

For her teammate, tool, permission and Stop hooks now receive two more values:

```
model
context_window.context_window_size
```